Lucía's agent is connected to a server that exposes her company's style guides over MCP (Model Context Protocol). Her TypeScript Agent SDK logging code filters for calls named `ReadMcpResource` and never matches one.

The actual tool names end in `Tool`, while the input types do not. `ListMcpResourcesTool` lists available MCP resources from connected servers, and `ReadMcpResourceTool` reads a specific resource from a server.

```typescript
// Tool name: ListMcpResourcesTool
type ListMcpResourcesInput = {
  server?: string;
};

// Tool name: ReadMcpResourceTool
type ReadMcpResourceInput = {
  server: string;
  uri: string;
};
```

For listing, `server` is optional. Reading needs both `server` and `uri`. Once Lucía changes her filter to `ReadMcpResourceTool`, she can record which server and URI each read targeted, and adding `ListMcpResourcesTool` captures the discovery calls too.